**Q: If I send several Claude Tag settings for a Slack workspace in one request and one gets rejected, do the rest still save?**

They do not. In the Claude API (beta), the Update Slack Workspace endpoint, `POST /v1/organizations/claude_tag/slack_workspaces/{id}`, is all-or-nothing: when any value in the request is refused, no setting from that request is stored. Suppose you send `enabled` and `instructions` together and one of the two values is refused. Neither change is saved, including the acceptable one. "Partial update" on this endpoint means only that you may omit settings you want left unchanged; it does not mean a request can partly succeed. After a refusal, correct the problem and send all the intended changes again.